Suppose a person must write a report drawing on dozens of articles, or produce academic work with extensive citations, or investigate a topic without knowing which sites hold the answers. Finding sources and combining many of them is not the ideal job for Claude in Chrome, the extension meant for targeted actions on specific websites. For open-ended discovery and wide synthesis, the recommended choice is the Claude apps.